**A conversation about what's in the search index after CMEK setup**

A new administrator and a more experienced one are discussing their Claude Enterprise organization, which uses a customer-managed encryption key (CMEK), the organization's own key for encrypting covered data.

**New admin:** If I upload a project file today, whose key covers its search index entry?

**Experienced admin:** Ours. After our key took effect, every chat and project file that gets added or updated is indexed under it.

**New admin:** And a file someone uploaded months before we had a key?

**Experienced admin:** Content indexed back then stays under Anthropic's key until it's updated or deleted. If someone updates that file now, it gets indexed under our key. Left alone, it stays where it is.

**New admin:** Suppose we revoked our key. Would that older indexed content be locked?

**Experienced admin:** No. Revoking our key doesn't lock content that was indexed before the key took effect.

**New admin:** One member says a file she uploaded on the very day we added the key never appears in results.

**Experienced admin:** That can happen. Content added on the day you add the key might be missing from search until it's next updated.

**New admin:** Another member searched for a phrase from inside a Cowork session that ran in the cloud and got nothing. Will an update fix that too?

**Experienced admin:** That's a different situation. Cowork sessions in the cloud aren't indexed at all, and that includes cloud runs of scheduled tasks. Search matches only their titles, so he should search for words from the session's title instead of words from its content.